What goes in the model ID for Claude Opus 5.6 on Microsoft Foundry? The name of a deployment that was created for Claude Opus 5.6. Hosting deserves a look before that deployment takes traffic. Prompts for an Azure-hosted deployment of Claude Sonnet 5, 5.5 or 5.6, or Claude Opus 4.8, 5 or 5.5, will be processed in a different place after the move, since Anthropic is the only host for Claude Opus 5.6 on Foundry.